Sprinto's Claude marketplace plugin, which helps authorized organization users inspect compliance status, lists tools for checks and monitors. Among them are:

```
action__ADD_CUSTOM_CHECK
action__ADD_PROGRAMMABLE_MONITOR
action__ADD_MONITOR_EXCEPTION
```

Each is an ADD action. The names point to a custom check, a programmable monitor and a monitor exception. Anthropic cannot verify that a developer's tools will work as intended or stay unchanged.